Tomás is building document search to supply Claude with passages from his company's manuals. He requests embeddings, the numeric representations of text that his vector database stores. A colleague's script returns encoded strings, while his own returns long lists of decimals, and he wonders whether one of them is broken.

Both outputs can be valid, since the embedding format is a choice made in the request. A reference answer about embeddings in the Claude Cookbook's retrieval augmented generation guide, published July 2, 2024, listed two options:

- With the format left unspecified, embeddings come back as lists of floating-point numbers.
- With the format set to "base64", they come back as Base64 encodings.

That guide builds its own system with embeddings from Voyage AI. Tomás wants plain numbers, so he leaves the format unset and asks his colleague to remove the "base64" setting.